**The replay fails although the original succeeded**

An invoice-reconciliation agent waits for accountants to approve matches. During the wait, a background job re-posts the saved JSON of the last call, and the Claude API rejects it. The live call, with the same fields, went through.

The job is a keep-alive request: a replay with `max_tokens` set to 0 and `stream` dropped that refreshes the 5-minute prompt cache holding the repeated prefix. The developer saved only the body, though. The live call used a beta feature and carried an `anthropic-beta` header, and without that header the beta-gated fields in the replayed body are rejected.

A keep-alive has to carry the original request's headers along with its body. The developer stores both together and has the job send the saved headers, `anthropic-beta` included, on every replay.